**The OAuth `state` check in Claude's Office add-ins**

`state` is a random value that Claude's Office add-in generates and stores locally before Google sign-in for Vertex AI or MCP connector authorization begins. When the user pastes the result back after sign-in, the add-in verifies that the returned `state` matches the stored one and rejects a mismatch. The check prevents an attacker from tricking a user into completing a sign-in that the attacker initiated.